"Your current network can't access this organization" is the title of the page shown to a person who reaches a Claude organization from a disallowed IP address. Claude Platform admins and Claude Enterprise owners are shut out like anyone else, unless the optional lockout protection is enabled, which opens the allowlist settings to them and nothing more. The page comes from IP allowlisting, a beta feature that limits access to trusted IP ranges.